**Q: An admin overwrote a secret in our GitLab configuration. I figured the Compliance API keeps a full before-and-after, so can I recover the old value from the update event?**

A: You can't. For `gitlab_configuration_updated`, recorded when an organization admin updates a self-managed GitLab configuration, secret credentials are never recorded. The event tells you only whether they were replaced. It isn't a full before-and-after either: previous/new field pairs appear only for the settings that changed in that update, so untouched settings have no pair. The same two rules apply to `ghe_configuration_updated`, which is recorded when an admin updates a GHE configuration. Both types are returned by `GET /v1/compliance/activities`, and code that parses them shouldn't expect a pair for every setting.